Subtitles for a streaming catalog go through a draft pass and a final pass. The developer considered keeping two near-identical agents on Claude Managed Agents, one per pass, only so that the final pass could run at a different level of effort.

One agent is enough. A session, which is one stateful interaction with a saved agent, can override `model` at creation for that session only. To run it at a specific effort level, `effort` goes inside the override's `model` object:

```json
{"id": "claude-opus-5-6", "effort": "high"}
```

The override replaces the agent's `model` object in full, so it must carry every setting that the session needs. Leaving `effort` out gives that model's default level, not the agent's stored one. The level strings are `low`, `medium`, `high`, `xhigh` and `max`, but a level that the chosen model doesn't support returns a 400 error, which the session-creation code should handle.